**Q: Our network uses a PAC file that sends some hosts to one proxy, some to another, and some direct. If I configure nothing, will the Claude Desktop on 3P app respect that or push everything through one proxy?**

The app respects it. With no proxy-related configuration, the Claude Desktop on 3P app follows the operating system's proxy settings. That includes a PAC (proxy auto-configuration) script or automatic proxy detection, if the OS is set up that way. PAC rules are evaluated for each request, so different hosts can go to different proxies or connect directly, exactly as your script says.

This describes the app window's own traffic, such as sign-in. The agent (the Claude Code engine) works differently: it receives the one proxy that applies to your inference endpoint.